`access_type` is an optional field on the Claude API request `POST /v1/user_profiles`, which creates a user profile (a record for one end customer). Leaving the field out produces an `application` user profile. That type is meant for end customers who use the developer's product. For example, this request body has no `access_type` and therefore creates an `application` profile:

```json
{}
```